Starting a fresh Windows meeting bot, an engineer needs to know what order the lines at the top of her main file should go in. The Zoom plugin in Anthropic's knowledge-work-plugins repository supplies a `main.cpp` template for the Zoom Windows SDK, whose headers have dependency bugs that make order matter. `<windows.h>` comes first, then `<cstdint>` and other standard headers, then the SDK headers, then third-party libraries, and the app's own headers last. The audio interface must precede the participants interface.

```cpp
#include <windows.h>
#include <cstdint>
#include <iostream>
#include <fstream>
#include <string>
#include <thread>
#include <chrono>

#include <zoom_sdk.h>
#include <auth_service_interface.h>
#include <meeting_service_interface.h>
#include <meeting_service_components/meeting_recording_interface.h>
#include <meeting_service_components/meeting_audio_interface.h>  // BEFORE participants!
#include <meeting_service_components/meeting_participants_ctrl_interface.h>
#include <rawdata/zoom_rawdata_api.h>
#include <rawdata/rawdata_renderer_interface.h>

#include <json/json.h>

#include "AuthServiceEventListener.h"
#include "MeetingServiceEventListener.h"
#include "ZoomSDKRendererDelegate.h"
```